Later changes to a Claude Enterprise MCP tunnel on Kubernetes require the chart version and digest of the release in use, so write them down when deploying an upgrade with them. A separate concern arises with one Docker Compose host: to keep it serving, choose the no-gap procedure over the regular one. Both points belong to the upgrade step called "Apply the change", which is followed by a test tool call.